Three causes can keep needed items out of an export from Claude Desktop on third-party (3P). A Windows program may be holding a file open, so the user closes other programs. The old device may run a version earlier than 6.6395.0, with its 100 MB limit on some files, so the user updates it. A design or slide deck may be left out after choosing **Last 30 days** or **Last 90 days**, so the user selects **Everything**. Each fix ends with a fresh export. An administrator's copy of the data is the fallback if the items still show on the export's last screen.